**I'm just starting out and don't have any contract templates of my own. Does the Propper plugin for Claude give me something to begin from?**

It does. The Propper plugin in the Claude marketplace has a skill called agreement-starter-pack, which installs a library of ready-to-use agreement templates. According to the listing, the library holds a mutual NDA and a one-way NDA (non-disclosure agreement), contractor and consulting agreements, an SOW (statement of work), an MSA (master services agreement), an offer letter, a waiver, and a settlement release. Propper is built for creating, sending and tracking agreements for e-signature, and generating documents from templates is one of the jobs that its listing names.